**Rig effects on performance comparisons**

Rig effects are distortions that come from the eval setup and not from the model under test. Two of them skew performance comparisons between variants of a Claude application. The first is uneven prompt cache warmth: when one variant runs warm and another cold, cost and latency differences are partly an artifact of run order, and a materially different cache-read share is the sign to flag. The second is retries counted as latency, which makes whichever variant hit more transient errors look slower.